**`enableArtifact` works in one direction only**

`enableArtifact` lets any Claude Code settings file (user, project, local, or managed) turn off the Artifact tool, which publishes session output as a private claude.ai page, by writing `"enableArtifact": false`. No file can turn the tool back on. A value of `true` equals leaving the key unset: it never overrides a `false` in another file, the `CLAUDE_CODE_DISABLE_ARTIFACT` environment variable, or the organization's admin setting.